A university IT technician, Sofia, has labs with 1080p, 1440p and 4K monitors and wants to know which captures she can send as they are. Anthropic's May 2026 computer use guide answers by model. On the Claude 4.6 family (Opus 4.6, Sonnet 4.6, Haiku 4.5), she should avoid 1920x1080 and above, because those sizes exceed the 1.15 megapixel limit and will be silently downscaled. On Claude Opus 4.7 the ceiling is 3.75 MP, so 1080p and 1440p are within budget. Native 4K without downscaling should still be avoided, even on Opus 4.7. In practice, Sofia must resize captures from all three kinds of monitor if she runs a 4.6 model, and only the 4K captures if she runs Opus 4.7.